The manager of a child feeding program hears that health colleagues elsewhere are turning spreadsheets into charts with AI. He asks whether interest has spread past health teams, or past a single country. At the International Rescue Committee (IRC), it has begun to. The IRC piloted Claude Enterprise in Burkina Faso to build offline HTML dashboards, where staff drag and drop a facility's Excel file to visualize core health indicators. Anthropic's customer story on the IRC reports two signs of wider demand. The IRC's nutrition and economic recovery teams have asked for the same approach to visualization. The regional measurement advisor, at the time of the story, was planning to deploy dashboards to other countries in West and Central Africa. Both are described as a request and a plan, not as finished rollouts.